With a holiday campaign ten days away, the owner of a jewelry store decides to start selling in Italy and needs to know whether a full Italian storefront can be ready in time. Under Reversia's earlier approach, it would have been too slow: launching a new language took two to three weeks. With Claude, Reversia, a translation platform for Shopify, reduced that launch to minutes, according to Anthropic's case study. The merchant's step is to activate the new language. Reversia then translates the entire store automatically, including products, collections, metafields, URLs, SEO (search engine optimization) metadata, and internal linking. The case study states that no manual verification of links or content completeness is required.